**Can toolset options cover every browser safeguard?**

No option passed to the toolset will isolate a host, filter container traffic, or hook the browser's requests. Those three jobs have to be built into the driver you supply and the environment you deploy it in. Options do handle the remaining half of the six steps for Claude's browser toolset, which is in beta for Python and TypeScript. Hand the SDK a URL policy, a policy confining uploads and downloads, and a `confirm` callable, and the SDK applies them.